The setup component, part of the tunnel stack that you deploy for a Claude Enterprise MCP tunnel, creates and adds the certificate authority (CA) under a single option: the setup token. It does neither under "your own CA" or "your own server certificate". In those two cases the work passes to people, in order. First you create the CA, and then an Owner adds it in claude.ai. Owner here covers both the Owner role and the Primary Owner role.